**Our team set up self-hosted sandboxes. That means all of Claude Managed Agents now runs on our machines, right?**

No, you may be mixing up two options with similar names. Self-hosted sandboxes move the execution of the agent's tool calls onto your infrastructure. Claude still runs on Anthropic's side.

The broader option is called Self-hosted Claude Managed Agents. It places the whole Managed Agents service on your own infrastructure, and you host four parts: the API, the agent loop, the storage and the sandboxes.

Pick by what you need to host. Self-hosted sandboxes fit when the tool calls should run on your machines. Self-hosted Claude Managed Agents fits when you want to operate the entire service yourself.